Having used the same model-routing library on earlier projects, a startup's technical founder reaches for its built-in reasoning option to vary thinking in a benchmark comparison that includes Opus. It looks shorter than writing a helper.

The eval-audit-and-sweep skill's tau2-bench reference, from the Picking the Right Model workshop in anthropics/cwc-workshops, rules this out. Models in the sweep are addressed through LiteLLM, but the reference says not to use LiteLLM's `reasoning_effort` there. According to the reference, that option maps to `thinking.type.enabled`, which Opus-4-7 rejects. The skill passes the settings itself through a patch to `src/tau2/agent/llm_agent.py`. For `claude-opus-4-7`, thinking on means setting `TAU2_AGENT_THINKING` to `{"type":"adaptive"}`, and the effort level comes from `TAU2_AGENT_EFFORT`, which the patch sends as `output_config` with the value `{"effort": effort}`.